# Reply to a support ticket: "Our retries keep failing on Claude Fable 5.2"

You wrote that your Messages API service rewrites its `system` prompt before each turn, returns earlier thinking blocks, and now retries this 400 error without success:

```text
messages.5.content.0: Invalid `signature` in `thinking` block. The block is bound to a different conversation. Remove the block, or set `thinking.block_binding.prefix_mismatch_behavior` to "drop_block". That setting requires the `thinking-binding-controls-2026-08-01` value in the `anthropic-beta` header.
```

Please take this error out of your retry logic, because an identical request body fails again every time. The message reports a failed prefix check, which Claude Fable 5.2 applies to each request to catch edits to `system`, `tools` or earlier messages. Thinking that follows such an edit is invalid. You are exposed because your code assembles `messages` itself. Histories managed by Claude Code, claude.ai, Claude Managed Agents or the Claude Agent SDK see no change.

Two immediate exits exist. You can remove the block named in the error, or you can set `thinking.block_binding.prefix_mismatch_behavior` to `"drop_block"` and send the beta header value quoted above. With `"drop_block"`, requests continue without the affected reasoning, and output tokens can go up. Use it only while you repair the edit. Once a mismatch can only mean a bug in your code, return to the default, `"error"`.

You also mentioned a second service that hasn't switched yet. Run the prefix check failure test against the model it uses today, Claude Fable 5.1 or Claude Opus 5.5. If it uses the MCP connector without pinning a server's tool list, run the test against `claude-fable-5-2` as well. A tool list that changes between requests counts as an edit for Claude Fable 5.2 thinking blocks, and not for blocks from those two models.